A venture associate has a valuation built on a dozen guesses. Her partner asks which guesses would move the answer most if they proved wrong.

Sensitivity analysis in the `creating-financial-models` skill, a custom skill for Claude in Anthropic's claude-cookbooks repository, addresses that question. It tests how key assumptions affect valuation in order to identify the critical value drivers. It needs three inputs: a base case model, the variable ranges to test, and the key metrics to track.

The outputs are sensitivity tables showing value ranges, a tornado chart that ranks the key drivers, break-even analysis, and charts showing relationships. The tornado chart's ranking is what the partner asked for.

One example request in the skill is: "Create sensitivity analysis showing impact of growth rate and WACC on valuation". WACC stands for weighted average cost of capital.